Suppose a developer keeps a second sign-in for the Claude Platform `ant` CLI under a named profile, `work`, and wants to look at that profile's state before editing it. Inspecting one particular profile takes a subcommand plus a flag that carries the name. The subcommand is `ant profile get`, and the flag is `--profile`:

```bash
ant profile get --profile work
```

Substituting another name, as in `--profile other-ws`, inspects that profile.